`mcp-usage` is a skill in Axe Accessibility, Deque's plugin in the Claude marketplace. Two conditions determine when it should be used. The Axe MCP Server tools, `analyze` and `remediate`, must be available, and the task must involve a topic such as accessibility, a11y (the short form of accessibility), WCAG conformance, keyboard navigation or modal dialogs.